**`client.beta.organization.claudeTag.bundles.targets` (Anthropic TypeScript SDK, beta)**

This beta namespace in the Anthropic TypeScript SDK handles the targets of a Claude Tag bundle, the organization-level resource under /v1/organizations/claude_tag/bundles. Four methods are available: `create`, `retrieve`, `list` and `delete`. It has no `update` method, which sets it apart from the sibling namespace `bundles.domains`, where `update` does exist.

```ts
client.beta.organization.claudeTag.bundles.targets.create(bundleID, { ...params })
client.beta.organization.claudeTag.bundles.targets.retrieve(targetID, { ...params })
client.beta.organization.claudeTag.bundles.targets.list(bundleID, { ...params })
client.beta.organization.claudeTag.bundles.targets.delete(targetID, { ...params })
```